Claude keeps calling a supplier by its old company name in Deepa's procurement project, and she wants to see what it wrote down and fix it. Her company uses Claude Desktop on third-party (3P).

Reading and fixing happen in two places. To review the project's memory files, the notes Claude saved for it, she opens the project's page and clicks the **Memory** row. Clicking a file shows its text. Right-clicking it and selecting **Copy path** gives its location on the device.

To edit or delete a project's notes, she opens **Claude's memory** in **Settings** instead. Where the configuration turns on the Claude tab, she goes to **Settings > Your Claude** and clicks **Open** next to **Claude's memory**, which lists a project's notes under its name. Before version 20.3155.0, the device must also be able to run Claude's virtual machine.